Priya maintains a travel app and has a working function that returns a city's weather. She tried explaining it to Claude in a paragraph of prompt text, but she wants a proper way to declare it in her Claude API requests.

The Claude API accepts such functions as tools. Each tool is a JSON schema with three parts: `name` identifies it, `description` says what it does, and `input_schema` defines the inputs it takes. Tools go in the request body as a `tools` array. In the Claude TypeScript SDK, with `client` as her SDK client and `messages` as the conversation, that looks like this:

```typescript
const tools = [
  {
    name: "get_weather",
    description: "Get today's current weather for a city.",
    input_schema: {
      type: "object",
      properties: {
        city: { type: "string", description: "The city to check" }
      },
      required: ["city"]
    }
  }
];

const response = await client.messages.create({
  model: "claude-sonnet-5",
  max_tokens: 1024,
  messages,
  tools,
});
```

Her code still runs the function whenever Claude requests it.